Threads Insights - Automations.app is a plugin in the Claude marketplace, made by Automations.app. Its listing describes it as a set of Threads analytics skills. Those skills cover post and account insights, follower growth, audience breakdowns, link attribution, content testing, and organic performance reporting. The listing page offers an "Add to Claude" button and files the plugin under Marketing and Websites.